**How the beta Connectors API identifies a directory listing**

A Connector Request, a Connector Request Block, and the listing that a Connector was added from are each identified the same way in the beta Connectors API on the Claude Platform. The API embeds the connector's listing from the connector directory. That embedded listing is used for identification and is not a resource of the API in its own right. The object type that carries it is `BetaDirectoryConnector`.